The old Compliance API address of Claude for Government Web stopped returning an empty list of events in Claude for Government release 2026.11.24.1. In a breaking change, the release made that address return a `410` error instead. A SIEM (security information and event management system) or log tool that still calls the old address needs to be moved to the current Compliance API, and the move requires a new key.